**`read`, `write`, `edit`, `glob` and `grep` as memory tools**

`read`, `write`, `edit`, `glob` and `grep` are the ordinary file tools in Claude Managed Agents, and in a self-hosted session they also serve for working with memory stores. `EnvironmentWorker` (Python, TypeScript or Go SDK) makes this possible by adding each store's directory to the tools' `allowed_roots`. A store attached with `access: "read_only"` is also added to `read_only_roots`. Each memory read or write by the agent appears in the session's event stream as an ordinary tool event.